# Reading the tool behind a permission request (TypeScript Agent SDK)

A hook that inspects a permission request in the TypeScript Agent SDK can always read the tool's name from the string `tool_name` and its input from `tool_input`. Since that input is typed `unknown`, TypeScript code narrows it before reading properties. Suggested updates come in `permission_suggestions` (`PermissionUpdate[]`) and MCP (Model Context Protocol) server details in `mcp_server` (`McpServerProvenance`), but both are optional and can be undefined. This shape, tagged `hook_event_name: "PermissionRequest"`, is `PermissionRequestHookInput`.

```typescript
function summarize(input: PermissionRequestHookInput): string {
  const count = input.permission_suggestions?.length ?? 0;
  return `${input.tool_name}: ${count} suggestions`;
}
```